**When advice is requested before the context is gathered**

Some agent workloads normally see their first advisor call at turn 7 or later. On those, Anthropic observed task performance 3 to 4 percentage points lower, as a correlation, when a reminder to consult the advisor arrived at turn 2. Reminded executors tend to act at once; for Claude Haiku 4.5 the immediate-call share was 98 percent. A call placed before the executor model has read the problem or collected context can take the place of a more useful later one. This is the main timing risk of the mid-conversation nudge in Claude's advisor tool (beta).